**Q: My Claude Managed Agents agent needs a third-party API key. Where do I put it, and can I read it back later?**

Put it in a vault, the Claude Managed Agents object that holds credentials. Create the vault with `POST /v1/vaults` and a `display_name`, then add a credential with `POST /v1/vaults/$VAULT_ID/credentials`. Anthropic's launch-your-agent skill shows it this way, where `$BASE` is `https://api.anthropic.com/v1`, `H` holds the request headers and `cred.json` holds the credential body:

```bash
VAULT_ID=$(curl -sS "$BASE/vaults" "${H[@]}" -d '{"display_name":"<founder name>"}' | jq -r .id)
curl -sS "$BASE/vaults/$VAULT_ID/credentials" "${H[@]}" -d @cred.json
```

To use the vault, pass its ID in `vault_ids` when you create a session or a deployment. You cannot read the secret back, because secrets stored in a vault are write-only.